**Two approval messages exist for the Enterprise Frontier Safeguards application. How do I tell them apart?**

Read the button next to the status on the application's page in the Verification Portal.

- **Approved** with **Finish setup**: continue to Finish setup, the step where you complete setup for Enterprise Frontier Safeguards (EFS, in beta).
- **You're approved** with **Set up organizations**: the EFS terms aren't open to your company. To pursue EFS, click **Contact support**.

The second status still leaves something available. Where Legacy zero data retention (Legacy ZDR) applies, you can get the data retention exemption in Finish setup. It lets internal-use organizations that already have Legacy ZDR, without HIPAA readiness turned on, use supported Covered Models (models that require data retention) under Legacy ZDR.